**Running a local build of the QuickDesign CLI against a local backend**

Working against a locally running QuickDesign backend, called the BFF, means setting `QUICKDESIGN_BASE_URL=http://localhost:3001` and putting a local Supabase JWT in `QUICKDESIGN_TOKEN`. The `quickdesign` binary for this comes from a clone on which `npm install`, `npm run build` and `npm link` have been run, the last step adding it to PATH. Commands such as these then exercise the setup:

```bash
quickdesign whoami
quickdesign spy brands --search anything --limit 3 --human
```

The repository to clone is `https://github.com/ottasilver/quickdesign-cli`.